**Q: Can I require sign-off for shell commands only, while the other Managed Agents tools get evaluated by the server? Or is the policy all-or-nothing?**

Policies can be mixed within the prebuilt toolset of Claude Managed Agents. Set the general permission policy in `default_config`, then override it for one tool with a `configs` entry:

```json
{
  "type": "agent_toolset_20260401",
  "default_config": { "enabled": true, "permission_policy": { "type": "auto" } },
  "configs": [
    { "name": "bash", "permission_policy": { "type": "always_ask" } },
    { "name": "web_fetch", "enabled": false },
    { "name": "web_search", "enabled": false }
  ]
}
```

Calls to `bash` now wait until you send a `user.tool_confirmation` event. The other enabled tools use `auto`, where the server runs, denies or pauses each call. This example also disables both web tools.